**Grouping by both project and project tag**

Grouping by both project and project tag makes a Usage and Cost Analytics API report (beta, header `analytics-usage-cost-2026-08-24`) show two kinds of empty rows separately. The first kind has no project ID and therefore no tag value. The second kind has a project ID but no tag value. Both are expected in a report. A filter for usage with no value narrows the output to rows without a tag value.